**My script tops up paused Claude Managed Agents sessions by taking the old cap and adding a small increment. Any flaw in that?**

The baseline is wrong. When a session pauses at its budget, the consumed list cost (usage priced at public list rates) usually sits a fraction past the old cap, because the model request that crosses the cap is allowed to finish. A new cap must be strictly greater than the consumed cost, so a small step up from the old `max_list_cost` can still land too low and return a 400.

Read the session's reported `usage.list_cost` and add your increment to that. If a $10.00 session paused at $10.12, then `"1005"` (amounts are in cents) is rejected, while `"1512"` grants about five more dollars.